**Q: We route Claude Code through our LLM gateway. Does our Claude Enterprise CMEK key cover its telemetry, and if not, how do I disable it?**

It doesn't in that setup. When Claude Code connects through an LLM gateway or proxy, meaning a custom `ANTHROPIC_BASE_URL`, your Claude Enterprise customer-managed encryption key (CMEK) does not apply to Claude Code's operational telemetry. That data is under Anthropic's key.

To turn this telemetry off, set the `DISABLE_TELEMETRY` environment variable to `1`. In a POSIX shell such as bash, that looks like this:

```bash
export DISABLE_TELEMETRY=1
```

Set it in the environment where Claude Code runs.